A trivia-game host bot is moving to Claude Haiku 5.5, and its sibling story generator to Claude Sonnet 5.5. Both keep their latest turns after long sessions are summarized, and both count on the API to discard leftover reasoning blocks. The developer asks whether that arrangement carries over.

It depends on the thinking setting. The summaries come from threshold compaction, a beta feature of the Claude Messages API. Setting `prefix_mismatch_behavior` to `"drop_block"` in the thinking block binding settings, together with the `thinking-binding-controls-2026-08-01` beta header, makes the API drop thinking blocks that fail the prefix check after a summary replaces the history.

On Claude Sonnet 5.5 and Claude Haiku 5.5, this works only when the request uses `thinking: {"type": "adaptive"}`. With any other thinking setting on those two models, the application must remove the `thinking` and `redacted_thinking` blocks from the kept assistant turn itself.